Whether the output memory store of a dream is whole or partial depends on how the run ended. Dreams are the asynchronous memory curation jobs of Claude Managed Agents, in research preview on the Claude API. A run that hit an error keeps whatever it wrote before the failure and shows `failed`. A run that someone stopped also keeps its partial store and shows `canceled`. In either case the store persists for inspection, and the Memory Stores API is the way to clean it up. Only a successful run delivers a fully populated store in `outputs`, under the status `completed`.